When a setting is missing from a Claude organization's list of enforced settings, one reason is that its administrators have no control over it: Anthropic policy governs it, or the organization does not have it available. Settings that report a compliance arrangement with Anthropic are exempt from that omission. They speak only for the organization level, so a single workspace's retention setting does not show in them. The Compliance API endpoint that behaves this way is `GET /v1/compliance/organizations/{organization_id}/settings`.